`model_usage` is a dict on the Python Agent SDK's `ResultMessage` that maps model names to per-model usage. It covers every model call made through the query pipeline, which means the main loop, subagents, and internal calls such as compaction and Workflow agents. Some helper calls run outside that pipeline and are excluded; token-counting requests are one example. Treat the numbers as an estimate, because they are not authoritative billing.